**Q: Writing a shell script around cURL for the Usage and Cost Analytics API cost report. What's my loop's stop condition?**

Stop when the response's `has_more` is `false`. Until then, send the same request again with `page` set to the `next_page` value from the response you just received. Keep the dates and group-by values the same on each request, and collect the rows from every page.

With cURL, that paging is your job, and a report by claude.ai project and project tag (beta, for Claude Enterprise organizations) is complete only once you've fetched the last page. If you'd like to skip the loop, use the SDK or the `ant` CLI, since both request every page for you.